Dev, a product manager, subscribes to TechCrunch, Morning Brew and Hacker News newsletters and clears the stale issues by hand on Sunday evenings. Usually a month is the right cutoff, though sometimes he wants a shorter one.

The email-agent demo in the claude-agent-sdk-demos repository has an example action template for those three senders: `archive-old-newsletters.ts`, with the id `archive_old_newsletters`. An action template is a TypeScript file that defines a one-click operation and the parameters that the chat agent can fill in. This template takes one optional number, `daysOld`:

```typescript
properties: {
  daysOld: {
    type: "number",
    description: "Archive newsletters older than this many days",
    default: 30
  }
},
required: []
```

The handler applies the same default itself with `const { daysOld = 30 } = params`, so an action created without the parameter archives newsletters older than 30 days.